Older Messages API code sometimes lists permitted MCP tools right next to a server's URL, name and token. That layout belongs to the deprecated `mcp-client-2025-04-04` version of the beta MCP connector, which Claude uses to reach remote Model Context Protocol servers. In it, a server entry in `mcp_servers` carried an on/off boolean called `enabled` and a list called `allowed_tools`, both wrapped in `tool_configuration`. Developers are directed to move such code to `mcp-client-2025-11-20`. Under that header the tool settings leave the server definition and become an MCPToolset object within `tools`.